**Q: I ran the advisor demo from the Building blocks workshop and I can't read what Opus told Haiku. Where did the advice go, and what should my code do with it?**

That is expected behavior. In `04_advisor.py` from `anthropics/cwc-workshops`, Haiku 5.5 is the executor (the model on the request), and it consults the `advisor` tool, which is backed by Opus 5.5. The advice comes back as an `advisor_redacted_result` block. On the 5.5 models that advice is encrypted so that only the executor can read it.

Your code passes the block back unchanged. What you can inspect are the last lines of the demo's output, which show what each model billed. The advisor tool is in beta (`advisor-tool-2026-03-01`).